**Two compaction betas on the Claude API**

Priya maintains a tutoring app where study sessions run for hours and eventually outgrow the model's context window. She wants earlier turns condensed into a summary, and she has copied one beta name from a teammate's code for both ways of triggering it.

Compaction on the Claude API writes that summary, and its two triggers use separate betas. Compaction on demand, where a separate request returns the summary, uses `compact-2026-09-04`. Compaction at a token threshold, where the request that crosses the threshold writes the summary first, uses `compact-2026-01-12`. In the Python SDK, each goes in the `betas` list:

```python
on_demand = {"betas": ["compact-2026-09-04"], "compaction": {"type": "summarize"}}

trigger = {"type": "input_tokens", "value": 50_000}
at_threshold = {
    "betas": ["compact-2026-01-12"],
    "context_management": {"edits": [{"type": "compact_20260112", "trigger": trigger}]},
}
```

Priya picks the trigger first, then sends the beta that belongs to it.